Duplicate callbacks on rejoining a Zoom Video SDK session are avoided by removing listeners during cleanup. Cleanup in a Linux app also means leaving or ending the session and releasing helper/client resources. Ahead of a deployment update, SDK version compatibility needs another check. The partner-built Zoom plugin in Anthropic's knowledge-work-plugins GitHub repository groups these points under the cleanup and upgrade posture step of its Video SDK Linux preflight runbook.